**Porting my remote-session lister over to local sessions in the Compliance API. Which filters carry across?**

The organization and user filters don't. The remote session list has them, but `GET /v1/compliance/apps/sessions/local` has neither: it returns metadata, without transcript content, for every linked organization your key can read. Local sessions are the ones that run on Claude Enterprise users' machines.

Narrow the results by time instead. The creation-time bounds are `created_at.gte`, `created_at.gt`, `created_at.lt`, and `created_at.lte`. Each takes an RFC 3339 timestamp, and the UTC offset is required, as in `2026-07-01T00:00:00Z`. If you want a single user or organization, filter the returned objects yourself using `user.id` or `organization_uuid`.